**Q: I assumed the spreadsheet checker in Claude's Earnings Reviewer plugin always has to go through the full workbook. Is that how it works?**

No. The skill is called audit-xls, and its scope is adjustable. The Earnings Reviewer listing in the Claude marketplace gives three options: a selected range, a single sheet, or the entire model. The skill audits a spreadsheet for formula accuracy, errors and common mistakes. Its coverage includes financial-model integrity checks, and the listing names "BS balance" as one of them, which is a test of whether the balance sheet balances. If you have edited only one block of formulas, you can scope audit-xls to that range.